An engineer who maintains an internal Model Context Protocol (MCP) gateway blocked out December 2026 for upgrading to the next version of the specification, and a colleague tells him the date has moved. The MCP roadmap, last updated 2026-11-16, confirms it: the next specification release is targeted for March 30, 2027, and that date replaces the earlier December 2026 target.

The March 2027 release is the first on MCP's six-month release cycle, and it uses the planning completed in August 2026. To reschedule his work, he can check the release page at https://voting.modelcontextprotocol.io/p/releases/2027-03-30, which lists the exact milestone dates and the Specification Enhancement Proposals (SEPs) targeted for the release. March 30 is a target, since the roadmap reflects current thinking rather than firm commitments.